**DNS-based discovery in SEP-2127**

DNS-based discovery was one of the alternatives weighed in SEP-2127, the proposal created on 2026-01-21 for MCP Server Cards, which are HTTP metadata documents describing remote Model Context Protocol (MCP) servers. The idea was to use DNS TXT records for discovery, similar to DKIM or SPF. The authors judged this too restrictive: TXT records would be limited to domain-level discovery and would not work for path-based or port-based MCP servers. SEP-2127 is Final and stands as a historical record of that decision.